# Troubleshooting: 400 errors from a per-message effort change

Per-message effort is a Claude API beta in which an empty `system` message carrying `output_config.effort` changes the effort level mid-conversation. Such a request can fail with a 400 error for the reasons below.

**`messages.N.output_config: Extra inputs are not permitted`**

The beta header is absent. `N` is the position of the effort `system` message in the `messages` array. Send `mid-conversation-output-config-2026-07-01` as a beta header. The Amazon Bedrock InvokeModel API (`bedrock-runtime`) takes the value elsewhere: put it in the request body's `anthropic_beta` array and not in a header.

**`output_config.effort requires a model that supports per-turn effort; this model does not`**

The model lacks the feature. Claude Fable 5 is one such model. Switch to a supported one, for example `claude-fable-5-1` or `claude-opus-5-6`, after checking that your platform offers the feature for it.

**`Extra inputs are not permitted` on Amazon Bedrock, with the beta value already sent**

Check the model. On Amazon Bedrock, models without per-message effort return this wording in place of the "per-turn effort" message, and Claude Opus 5 returns it there too.

**An error saying that effort cannot change when thinking is disabled**

The request turns thinking off. The setting that triggers the error depends on the model:

| Model | Setting that causes the error |
| --- | --- |
| Claude Opus 5 | `thinking: {"type": "disabled"}` |
| Claude Haiku 5.5 | `thinking: {"type": "disabled"}` |
| Claude Sonnet 5.5 | `thinking: {"type": "between_tools"}` |

Either of two edits lets effort vary. Leave the `thinking` field out of the request (the C# and Go SDKs call it `Thinking`), or send `thinking: {"type": "adaptive"}`.